**We run on Claude Platform on AWS. Does sending events to a Managed Agents session still go to api.anthropic.com?**

No, that host is for the Claude API. On Claude Platform on AWS, the beta Send Events endpoint for Claude Managed Agents has its own address, with your AWS region built into the hostname:

```
https://aws-external-anthropic.$AWS_REGION.api.aws/v1/sessions/$SESSION_ID/events
```

Set `AWS_REGION` to your region and `SESSION_ID` to the session you are sending to. The path after the host, `/v1/sessions/$SESSION_ID/events`, matches the Claude API, and it is still a POST with an `events` array in the JSON body. Anthropic's AWS example also signs the request with AWS SigV4 and passes the workspace in an `anthropic-workspace-id` header.